**`CLAUDE_CODE_LOOP_KEEPALIVE`**

`CLAUDE_CODE_LOOP_KEEPALIVE=1` keeps the older behavior of self-paced `/loop` in Claude Code, in which a turn that finished without rescheduling got a fallback wakeup. Claude Code 2.1.319 (November 6, 2026) replaced that default: a self-paced `/loop` was changed to end when a turn finishes without rescheduling. Setting the variable to `1` brings the fallback wakeup back.

```bash
CLAUDE_CODE_LOOP_KEEPALIVE=1 claude
```